The Send button in the Cowork composer stays in its standard form while a response is running, a change made in Claude Desktop v1.21459.0 (2026-07-14). It appears when you type. Sending a message in the middle of a response queues that message, and the composer no longer shows a separate Queue button for this.